For an integration-test lab, the team behind a car-wash loyalty app wants its Java Claude client to use the lab's own rules for which certificates and hostnames to accept. One developer suggests applying the same setup in production for consistency.

The Anthropic Java SDK exposes custom HTTPS/SSL settings through three methods on the client builder, each taking an object that the application supplies:

```java
import com.anthropic.client.AnthropicClient;
import com.anthropic.client.okhttp.AnthropicOkHttpClient;

AnthropicClient client = AnthropicOkHttpClient.builder()
    .fromEnv()
    .sslSocketFactory(yourSSLSocketFactory)
    .trustManager(yourTrustManager)
    .hostnameVerifier(yourHostnameVerifier)
    .build();
```

That pattern serves the lab. Copying it to production for consistency alone is a poor trade, because most applications should not call `sslSocketFactory()`, `trustManager()` or `hostnameVerifier()` and should use the system defaults instead. The defaults include special optimizations, and those can be lost when the implementations are modified.